A load balancer might route a request by reading its header while the server behind it acts on the request body. If the two carry different values, each component relies on a different source of truth, and that gap can become a security vulnerability. The Model Context Protocol (MCP) guards against this in its Streamable HTTP transport, revision 2026-07-28: a server that processes the body MUST refuse every request whose header values disagree with the matching values in the body. The specification calls this requirement server validation.